**Claude Desktop servers in local Code tab sessions**

Servers that users add to Claude Desktop still load in local Code tab sessions even when `managed-mcp.json` contains an empty server map to disable MCP. Blocking them takes an empty allowlist that users can't broaden, set where Claude Desktop reads the lists:

```json
{
  "allowedMcpServers": [],
  "allowManagedMcpServersOnly": true
}
```

In addition, `desktopMcpServersListScope` must not be set to `"off"`.